An empty list was what a greeting-card startup's developer hoped to see after tearing down breached workloads, but a few names remain. Which leftovers are harmless?

After the Helm stop commands for a compromised, archived Claude Enterprise MCP tunnel, the final check is:

```bash
kubectl -n mcp-tunnel get pods
```

Only two kinds of pod can stay. The `mcp-tunnel-setup` pods of a failed setup Job may remain until the stored credentials are deleted later in the response. With Argo CD, finished pods of the `mcp-tunnel-cert-renew` CronJob may remain too. Any other tunnel pod in the output means the stop commands have to be run again.

The startup doesn't use Argo CD, so the second allowance doesn't apply. Its list shows a gateway pod alongside a failed setup pod, and the gateway pod calls for another run.